In staging, a furniture workshop's cut-list agent records why each consultation with a stronger model ended. In production the same log column is blank, though both environments use identical models.

The difference lies in the advisor tool definition (Messages API, beta, header `advisor-tool-2026-03-01`), which lets an executor model consult an advisor model. An advisor result carries `stop_reason` only when `max_tokens` is set on that definition, and omits the field otherwise. This holds for both the plaintext `advisor_result` and the encrypted `advisor_redacted_result`. Staging sets the cap and production doesn't. Adding it to production brings the field back:

```json
{
  "type": "advisor_20260301",
  "name": "advisor",
  "model": "claude-opus-5-6",
  "max_tokens": 4096
}
```

The field describes the advisor's sub-call, not the executor's response. Its values match the top-level Messages API `stop_reason`, typically `"end_turn"`, or `"max_tokens"` when the cap is reached.